**We're designing one nightly job that uses only the parent organization's key for all child organizations. Can it slice spend by our `department` project tag?**

Not with that key. In the Claude usage and cost analytics API (beta, header `analytics-usage-cost-2026-08-24`), a parent organization's key does report across its child organizations, but tags belong to each organization separately. Any request made with the parent's key that groups by a project tag or filters by one returns a `400` error.

Plan the job as a loop instead. Send the tag request once per child organization, each time with that child's own Analytics API key:

```
group_by[]=tags.claude_project[department]
```

Chat and session tags, which use `claude_apps` in place of `claude_project`, fall under the same rule, so they need the child organizations' keys too.